**I'm new to the Anthropic Python SDK. I can see my Managed Agents session's output files in a list, but how do I actually save one to disk?**

Saving takes two calls. `client.beta.files.download` (beta) fetches a file by ID, and the object it returns has a `write_to_file` method that takes a local path:

```python
import os

out_dir = os.path.join("session_files", session.id)
os.makedirs(out_dir, exist_ok=True)

files = client.beta.files.list(
    scope_id=session.id,
    betas=["managed-agents-2026-04-01"],
)
for f in files.data:
    if not f.downloadable:
        continue
    file_content = client.beta.files.download(f.id)
    out_path = os.path.join(out_dir, f.id)
    file_content.write_to_file(out_path)
```

The loop skips entries that aren't downloadable because a Claude Managed Agents session's list includes mounted input files too. The local path uses `f.id`, since `f.filename` is untrusted.